During a maintenance window, a newspaper's proxy server goes offline, and reporters message Yusuf at the service desk: Claude's requests are failing, although the office internet line itself is up.

Their devices run Claude Desktop on 3P with a proxy pinned through the managed key `egressProxyUrl`, which works in version 1.44121.1 or later and sends the app's traffic through one named proxy. If that proxy is unreachable, requests fail. The app does not fall back to a direct connection, so a working internet line doesn't help.

Yusuf can bring the proxy back, or change the key to a reachable proxy and have reporters quit and reopen Claude Desktop, which reads the key once at launch. The other pinning key behaves differently: when the script named in `egressProxyPacUrl` cannot be downloaded, the app connects directly.